Parents using a school-newsletter digest app send links of two kinds: ordinary webpages and PDF lunch menus. The developer was planning a separate PDF download-and-extract step, plus logic to decide when a link should be opened.

Claude Platform's web fetch tool covers both. Once it is in a Messages API request, for example with `claude-opus-5-6`, the flow has four parts:

1. Claude determines when to fetch, based on the prompt and the available URLs.
2. The API retrieves the full text content from the URL.
3. For PDFs, the API returns the content as base64-encoded data and processes it like a directly attached PDF document.
4. Claude analyzes the content and responds, with optional citations.

In Python, the tool is added like this:

```python
tools=[{"type": "web_fetch_20260318", "name": "web_fetch"}]
```

Pages dynamically rendered with JavaScript are not currently supported.